An operations engineer is deploying the server behind a web app that runs inside Zoom. The developer is away, and he needs to know which settings to fill in and where each value comes from.

The zoom-apps-sdk skill in the partner-built Zoom plugin (in Anthropic's knowledge-work-plugins repository) lists five environment variables for a Zoom App. `ZOOM_APP_CLIENT_ID` and `ZOOM_APP_CLIENT_SECRET` are the app's client ID and client secret, both found in Zoom Marketplace under the app's App Credentials. `ZOOM_APP_REDIRECT_URI` is the OAuth redirect URL, formed from the server URL plus `/auth`. `SESSION_SECRET` is the cookie signing secret, which he creates by generating a random string. `ZOOM_HOST` is the Zoom host URL, `https://zoom.us` or `https://zoomgov.com`.

Only the two credentials are copied from Marketplace, and he sets the other three himself.